Only two upper bounds come for free in a hillclimb eval report: 10 for criteria of kind `"judge"` or `"float"`, and 1 for criteria of kind `"binary"`. A rubric marked out of 5 or out of 100 is not covered by those defaults, so its bound must be declared. The place for it is the optional numeric `scale` on the `Metric` entry in the hillclimb/v2 `state.json`.

```json
[
  { "id": "passed", "kind": "binary" },
  { "id": "clarity", "kind": "judge", "scale": 5 }
]
```